**What a Claude Tag catch-up prompt returns**

Claude Tag catch-up prompts, the Slack messages that ask @Claude for a recap, always return the same kind of result: a summary of what was said in Slack. The frequency is what varies. Depending on how the prompt is worded, the summary comes back a single time or it comes back every morning. A request to catch up since Monday runs once, and a request that begins "every weekday at 9am" repeats.